**Q: What's the mental model in Claude Academy's AI Capabilities and Limitations course? Short version, please.**

It has two parts. First, the course describes four properties of AI and treats each one as a continuum, a range along which a task can sit at different points. Second, it treats the characteristic failures of AI as intersections of those properties, the places where properties meet. In practice you ask where your task lands on each of the four continuums, and when a familiar failure shows up, you ask which properties are crossing to produce it. The course calls this a working mental model.